**Q: I help run IT for a district, and what worries me is the evening, when teachers are gone. How do districts on MagicSchool handle student chats after classes end?**

Keanon O'Keefe, Senior Product Manager for AI Trust, Safety, and Quality at the K-12 AI platform MagicSchool, described two approaches. One option is to pause the interactive student chat rooms, which prevents any student interaction after classes. For after-hours monitoring, he said, some schools and districts employ additional platforms or companies that offer human review of flagged messages, meaning the student messages that moderation has marked as concerning. O'Keefe noted that each district is governed by its own policies and protocols, so the process varies from one district to another.